Migrating to Claude Opus 5.6 involves two checks. First, retest the effort parameter: a given level yields a different amount of thinking than on Claude Opus 5.5, and the default, `medium`, is one level below that of Claude Opus 5 and earlier Opus models. Second, code that ran with thinking off should omit the `thinking` field (`Thinking` in C# and Go). Sending `thinking: {"type": "disabled"}` returns a 400 error at every effort level.